During a code review at a podcast studio, Wen notices that a booking script sends the description of its `get_current_datetime` function to Claude twice: once with the user's question and again when returning the function's output. The script calls Claude on Google Cloud's Vertex AI. The second copy looks redundant, since Claude already has the time, and Wen proposes deleting it.

The second copy should stay. That description is the tool schema, and in Claude's tool use workflow it belongs in the follow-up request as well, even though Claude probably won't need to call tools again. The conversation history in that request refers to the tool: it contains Claude's tool use block asking for the call and the tool result block answering it. Claude needs the schema to understand those references.